**What stays the same when a telemetry destination update moves platforms**

Moving a curl call that updates a telemetry destination (an OpenTelemetry export endpoint; the operation is in beta) from the direct Claude API to Claude Platform on AWS or Google Cloud (Anthropic managed) changes the address and the credentials. The body format and the version value carry over: all three calls send JSON and the version `2026-10-21`. The headers that declare them are `Content-Type` and `anthropic-version`:

```bash
-H 'Content-Type: application/json' \
-H 'anthropic-version: 2026-10-21'
```